IDs beginning with `wrkspc_` identify workspaces, and a Python program supplies one when its Claude API key has no single-workspace scope. In the Anthropic Python SDK, the ID is sent as the value of an HTTP header named `anthropic-workspace-id`. The place to set that header is the client's `default_headers` argument.

```python
import anthropic

headers = {"anthropic-workspace-id": "wrkspc_..."}
client = anthropic.Anthropic(default_headers=headers)
```